Six cents of a $0.078 Claude API bill can go to thinking alone. The breakdown is $0.06 for 3,000 tokens of thinking, $0.01 for a 500-token answer, and $0.008 for a 2,000-token prompt, all in USD. The thinking is paid for again on the next turn, where it comes back as input beside the earlier prompt and answer. These amounts follow from $20 per million output tokens and $4 per million input tokens, the rates of Claude Opus 5.5.